**Your plugin uses an MCP server that you operate**

When the plugin you're sending to Anthropic's directory references a remote MCP server, check who runs that server. If you do, the plugin isn't the only thing to submit. The plugin itself goes in through the developer portal at claude.ai/directory/manage as a **Plugin bundle**, and the server should also be submitted to the directory, as a connector.